Your Anthropic account team creates the user profile link for a Claude in Microsoft Foundry deployment hosted on Anthropic. What gets linked is the organization holding your Foundry resource. Send the team two values: that resource's Azure tenant ID and the ID of the organization that creates your user profiles, which is on the Claude API. After that, hold off on sending user profile IDs until the team confirms the link.